One `try` block was supposed to protect a real-estate listing writer from broken tool arguments, yet damaged listings still reach disk. The app streams Claude Opus 5.6 through the Anthropic Python SDK with `"eager_input_streaming": True`, which streams tool input as it is generated and ends server-side validation of it.

Bad tool JSON then takes three forms, and an exception covers only the first:

1. JSON the SDK cannot parse at all raises `ValueError` from the stream iterator, so the guard must wrap the stream.
2. Input cut off by the token limit parses as a valid partial object. The signal is `response.stop_reason == "max_tokens"`.
3. Malformed JSON can parse silently into a truncated or mistyped object. Only validating `block.input` on each `tool_use` block reveals it.

The listing writer needs all three checks before it saves a file.